**Status words on Claude Platform, explained through dated cases**

*Research preview.* Fast mode launched with this status on February 7, 2026. Limited to Claude Opus 4.6 and set through the `speed` parameter, it generated output tokens up to 2.5x as fast at premium pricing. A developer who wanted it at launch had to join a waitlist.

*Beta and out of beta.* Structured outputs, which guarantee schema conformance for responses, held both labels at once. After adding Claude Haiku 4.5 on December 4, 2025, the feature left beta on the Claude API on January 29, 2026 for Claude Opus 4.5, Claude Sonnet 4.5 and Claude Haiku 4.5, bringing wider schema support and improved grammar compilation latency. It was still in beta on Microsoft Foundry and Amazon Bedrock.

*Deprecated.* The word applied to a setting as well as to a model. On February 5, 2026, manual thinking (`type: "enabled"` with `budget_tokens`) was deprecated for Claude Opus 4.6. Adaptive thinking, `thinking: {type: "adaptive"}`, was the recommendation, and the effort parameter took over control of thinking depth on new models. Among models, the deprecation of Claude Haiku 3.5 was announced on December 19, 2025.

*Retired.* Claude Opus 3 (`claude-3-opus-20240229`) was retired on January 5, 2026, and every request to it returns an error. Anthropic recommended Claude Opus 4.5, with significantly improved intelligence at a third of the cost. One exception was provided: researchers can ask for continued API access through the External Researcher Access Program.